An online store's support bot nulls out the speed on its backup model to keep those replies at the ordinary rate, yet the backup attempts still run fast. The entry in its Python code looks like this:

```python
{"model": model, "speed": None}
```

The cause is the beta version. In server-side fallback, where the Claude API retries a refused request on another model, a `null` speed on a fallback entry means different things under two betas. With `server-side-fallback-2026-07-01`, the attempt runs at standard speed. With `server-side-fallback-2026-06-01`, `null` counts as not set, so on a request with `speed: "fast"` the attempt runs fast wherever fast mode is available and has room.

The developer can move to `server-side-fallback-2026-07-01` and keep `null`. The other fix is to set the entry's `speed` to `"standard"`, which runs the attempt at standard speed.